**What conclusions can an effort test on the Claude API even lead to? I'd like to know before I spend money running one.**

There are three. After replaying the same requests at each `output_config.effort` level, the cost-quality curve reads as one of these:

- **Flat:** the lower setting already does this workload's work.
- **Steep:** the higher setting is earning its cost, and you now have a measured number showing it.
- **Mixed:** particular tasks flip between passing and failing. Name them, because they are the candidates for two further levers: running everything at a low setting and re-running only the failures at a higher one, or raising effort only on the user turns that need it.